Running an agent on managed infrastructure through the Claude API involves three jobs: defining a reusable, versioned configuration, setting up a sandbox template, and running a stateful session in a managed cloud sandbox. Each job has its own endpoint group: Agents at `/v1/agents`, Environments at `/v1/environments`, and Sessions at `/v1/sessions`. These beta APIs are the ones covered by the Claude Managed Agents reference.